A 2,000-token prompt is too short to cache on Claude Haiku 4.5, which needs at least 4,096 tokens. On Claude Haiku 5.5 it qualifies, since that model caches prompts from 512 tokens up. Length alone doesn't cause the caching described here: a prompt in the range between 512 and 4,096 tokens is cached on Claude Haiku 5.5 when the request sets `cache_control`.